**Lab: a first Messages request signed with an OAuth token**

*Goal.* Send one message to `claude-opus-5-6` from curl, using the login held by the `ant` CLI in place of an API key.

*Background.* The Claude API accepts the two credential types in different headers. An API key goes in `x-api-key:`. An OAuth token, which `ant auth login` obtains, goes in `Authorization: Bearer`. If you start from an existing curl or httpx script, pasting the token where the key was is not enough, because the header line has to change as well.

*Step 1.* Log in with `ant auth login`.

*Step 2.* Send the request.

```sh
curl https://api.anthropic.com/v1/messages \
  -H "Authorization: Bearer $(ant auth print-credentials --access-token)" \
  -H "anthropic-version: 2026-10-21" \
  -H "content-type: application/json" \
  -d '{"model": "claude-opus-5-6", "max_tokens": 1024, "messages": [{"role": "user", "content": "Hello"}]}'
```

*Observe.* Three headers are present, and none of them is an OAuth beta header. Should a raw HTTP call of this kind answer 401, try it again with one more line:

```sh
  -H "anthropic-beta: oauth-2025-04-20" \
```

*Step 3.* Repeat step 2 in a terminal where `ANTHROPIC_API_KEY` is set. The substitution yields the profile's token there too, since `--access-token` always reads the named or active profile regardless of that variable.

*Step 4.* Run the command again later. Because `print-credentials` executes on every invocation and refreshes the token when necessary, you do not need to paste in a new value by hand.